A Claude Code mod is a TypeScript function that hooks into an event. Claude Code emits an event each time it does something, for example calling a tool, asking for permission, or drawing part of the screen. The mod can run before the event, after it, or instead of it. It can also wrap the event, which means running code both before and after.